Ports 3000 through 3003 serve the storefronts of `retail`, `travel`, `telecom` and `entertainment`, in that order, while ports 3100 through 3103 serve the matching portals. Which surface comes up depends on a flag: none gives the storefront, `--merchant` swaps in the portal, and `--all` brings up the two together. Seeing the travel storefront on :3001 and its portal on :3101 at once looks like this:

```bash
python scripts/run_demo.py travel --all
```

The script handling these four verticals is `scripts/run_demo.py` in the anthropics/commerce-agents repository.